Eligibility is attested one end customer at a time, so a blanket switch does not fit a company that serves Claude to many customers through Amazon Bedrock. Flipping the program on for the whole AWS Organization or account defeats the separation between customers, and a request naming no linked project (a project tied to a customer's user profile) can then fail with a 400 error. The correct setting for a platform is Enterprise Frontier Safeguards (EFS) on the projects of eligible end customers only.